The ownership model in Anthropic's single-agent-loop-kit, summarized in its upkeep step (Step 5), divides a shared agent between two kinds of team. One small central team owns the system prompt, the shared end-to-end eval, and the review of anything new. Each domain team owns its skills and tools, names a person responsible for them, and ships an eval with each skill. A final rule applies to all of them: "Nothing new ships without a run of the shared eval."